**`off reason=<reason>` in a self-hosted runner's log**

A Claude Code self-hosted environment (public beta on Team and Enterprise plans) runs cloud sessions on runners that you deploy in your own network. When a runner's `auto mode server check` line ends `off reason=<reason>`, at least one model request in that session went without auto mode's server-side classifier review. One unreviewed request is enough to produce `off`. The check requires Claude Code v2.1.341 or later on the runner and in the session, and the line's wording can change in any release.